**Client-level versus per-call fetch settings: which wins?**

*Most of my Claude requests in TypeScript should share the same low-level `fetch` settings, but one call needs something different. Do I have to build a second client?*

One client is enough. The Anthropic TypeScript SDK accepts a `fetchOptions` object, holding `RequestInit` options, both when you create the client and when you make a request. It customizes requests without overriding the `fetch` function. Put the shared settings on the client:

```typescript
const client = new Anthropic({
  fetchOptions: {
    // `RequestInit` options
  }
});
```

Then provide `fetchOptions` on the call that differs, since request-specific options override client options.

Proxies are configured through the same object, with a key that depends on the runtime: `dispatcher` on Node.js, `proxy` on Bun and `client` on Deno.